An in-house lawyer is assessing a feature and wonders whether the write-up needs a survey of what government agencies think about it.

In the `feature-risk-assessment` skill, part of Anthropic's Product Counsel plugin (`product-legal`) in the `claude-for-legal` repository, the regulatory landscape section is conditional. It is included only if a regulator is actively interested in the space; otherwise it is left out. When it does appear, it covers three points:

- which regulator, and what it has said or done recently
- how this feature would look to that regulator
- whether the company would rather the regulator hear about the feature from the company or from a headline

The skill warns that citations in the assessment, especially here, were generated by an AI model and not verified against a primary source. He should check each one in a legal research tool before the document reaches a decisionmaker.